**Q: So whenever the amendment-history skill works out document order by itself, there's a confidence warning on the output?**

No, the note is conditional. When the order was inferred rather than confirmed by the user, the amendment-history skill in Anthropic's claude-for-legal commercial-legal plugin tells Claude to note confidence at the top of the output only where the order is uncertain. The note names the specific document in doubt, using this wording:

> "Order inferred from document titles — one item I was less certain about: [specific document]. Confirm if this affects your review."

An inferred order with no uncertain document therefore calls for no confidence note.